**Reading the Level 3 eval code in the Claude Cookbook RAG guide: both evaluations run against `level_three_db`, right?**

They don't. In the Python evaluation code for Level 3 (summary indexing plus re-ranking) of the Claude Cookbook's "Retrieval augmented generation" guide, published July 2024, only the retrieval evaluation receives `level_three_db`. The end-to-end evaluation, which scores the final answers, is passed `level_two_db`, the database from Level 2.

```python
evaluate_retrieval(retrieve_advanced, eval_data, level_three_db)
evaluate_end_to_end(answer_query_advanced, level_two_db, eval_data)
```

That means `level_two_db` has to exist already when the Level 3 code runs. If you adapt the code and want both measurements taken on the same database object, pass `level_three_db` to the second call. The argument order also differs: `evaluate_retrieval` takes the data before the database, and `evaluate_end_to_end` takes the database first.